**Spend limits in Organization settings > Usage before a seat migration**

Organization settings > Usage is where a Claude Enterprise organization reviews its organization, group, and individual spend limits. Review them before moving from a legacy seat-based plan (Standard and Premium seats) to the usage-based single Enterprise seat. After the move, these limits count all usage, not just usage credits, which seat-based plans use to let members continue past their seat's usage limits. A low limit can therefore quickly block users.